**Spending no more than needed to see a latency effect**

Runs against the Claude API are billed, so paying for a full evaluation to observe something that existing logs already reveal wastes money. Going too cheap fails differently: a single timed request cannot show an effect that builds up over a whole task. Both mistakes are avoided by first asking what the change touches, then taking the cheapest route that can see it, whether that is the whole eval, one request shape, the logs, or a count on recorded runs.